Issue triage, internal documentation search, status reporting, backlog creation and task capture from meetings each have a named skill in one Claude Code plugin. In that order, the skills are `/triage-issue`, `/search-company-knowledge`, `/generate-status-report`, `/spec-to-backlog` and `/capture-tasks-from-meeting-notes`. All five are among the skills available in Atlassian MCP, the Claude marketplace plugin for Atlassian Cloud products.